**Q: My team runs everything on Google Cloud. Is there an Anthropic course that teaches Claude from that angle, and what's in it?**

Yes. Claude Academy has a course called "Claude with Google Cloud's Vertex AI", which teaches how to use Claude through Vertex AI. Its modules run in this order:

1. Accessing Claude with the API
2. Prompt evaluation
3. Prompt engineering techniques
4. Tool use with Claude
5. Retrieval Augmented Generation
6. Features of Claude
7. Model Context Protocol
8. Agents and workflows
9. Final assessment

The course starts with API access and Vertex AI setup, moves through prompting, tools and retrieval, and reaches agents and workflows just before the final assessment.